**Custom temperature rejected on Claude Sonnet 5.5**

*I remember sampling settings clashing with extended thinking, so I thought the restriction only applied to thinking requests. Can I set my own `temperature` when I'm not using thinking?*

No. Claude Sonnet 5.5 rejects non-default values for `temperature`, `top_p` and `top_k` whether or not the request uses thinking. On this model the restriction isn't tied to extended thinking, so changing your `thinking` configuration won't get a custom sampling value accepted. Remove those three overrides from your Claude API request so they stay at their defaults. A Python SDK call without them looks like this:

```python
client.messages.create(
    model="claude-sonnet-5-5",
    max_tokens=16000,
    thinking={"type": "adaptive"},
    messages=[{"role": "user", "content": "Explain quantum computing."}],
)
```